Whether a failed scheduled run halts a Claude Managed Agents deployment depends on whether the error is recoverable. A rate limit is recoverable, so the deployment is not paused. An archived subagent or archived environment is not, so the deployment pauses automatically and the beta webhook `deployment.paused` fires, the same event sent for a pause made on request. When the schedule resumes, the event is `deployment.unpaused`.